# Decision Guide: Four Questions Behind a tax-season-organizer Estimate

Anthropic's small-business plugin includes the tax-season-organizer skill, which guides Claude through quarterly estimated tax calculations. Its reference figures are for the 2025 tax year. Four questions determine much of what the output must say.

**Has a due date passed with nothing paid?**
If so, the skill has Claude say it out loud instead of blending the missed amount into later quarters without comment. Interest and penalty on a late payment run from that payment's own due date, not from the following one.

**Are any quarters still ahead?**
If some remain, the liability is divided across those quarters only. If none remain, Claude is told to state that the balance is due with the return and to note the filing deadline.

**Did prior-year adjusted gross income (AGI) exceed USD 150,000?**
The answer changes the safe harbor test, the payment level that avoids underpayment penalties. As the skill states it, total estimated payments must reach at least the lesser of a prior-year amount and a current-year amount.

| Prior-year AGI | Prior-year test | Current-year test |
|---|---|---|
| Exceeded USD 150,000 | 110% of prior-year tax liability | 90% of current-year tax liability |
| Did not exceed USD 150,000 | 100% of prior-year tax liability | 90% of current-year tax liability |

**Does the owner expect a particular item to be in the estimate?**
Eight items are not included: state and local income taxes, the QBI (qualified business income) deduction, the home office deduction, vehicle deductions, depreciation / Section 179, retirement contributions (SEP-IRA, Solo 401k), the self-employed health insurance deduction, and prior-year net operating loss carryforward.

The plugin notes that it assists with small business workflows but does not provide tax advice.